Position matters differently for two groups of JSON Schema keywords when an MCP tool is declared as a custom tool in Claude Managed Agents (beta). Reference keywords like `$ref` are refused at any depth, while `oneOf`, `anyOf`, and `allOf` are refused when they sit at the schema's top level. Keywords typical of MCP server output, `title` and `additionalProperties` among them, are fine. All of these rules apply to the custom tool's `input_schema` field.